**Q: We upgraded the SDK, so the tool runner can't execute a half-finished tool call anymore. Correct?**

Only partly. With Claude API structured outputs, a stream helper's final message can end with a `tool_use` block whose input is incomplete, a concern on Claude Opus 5.6 and Claude Sonnet 5.6 when schema enforcement fails. Older SDK tool runners (beta) can run that call, so updating was right.

Current releases still run it through `generate_tool_call_response()` / `generateToolResponse()`, and also when you add the turn with `pushMessages()` or `setMessagesParams()`. Confirm that `stop_reason` is `tool_use` before using those.

Separately, `run_tools_eagerly` / `runToolsEagerly` lets a complete call run before the stop, so a tool can already have executed when you learn how the response ended.